During setup, Claude Code's PR Steward can be on while it still covers none of your GitHub repositories. To move past that state, pick a repository and turn on PR Steward for it. The **Claude Ship** page in your Claude organization's admin settings flags the state with the message "PR Steward is on but not watching any repositories yet."